Developers started assuming that AI-generated code was correct and trusted it without proper review, while review processes built for human-written code couldn't cope with how fast AI produced it. The speed that made AI coding attractive thus created quality and oversight problems beyond the reach of existing tools. This diagnosis appears in Anthropic's customer case study on cubic, the Claude-powered code review platform.